**I'd rather set keys directly than click through the UI. What's the minimum for Vertex, and can I add a second credential as a fallback?**

Provide exactly one credential source, so don't add a fallback. To run Claude Desktop on 3P against Google Cloud's Agent Platform (formerly Vertex AI) through configuration keys, you need three things: `inferenceProvider` set to `vertex`, a project and a region, and that single credential source. The project goes in `inferenceVertexProjectId` and the region in `inferenceVertexRegion`. For the credential, choose among a service-account key (`inferenceVertexCredentialsFile`), in-app Google sign-in (the `inferenceVertexOAuth*` keys), in-app Workforce Identity sign-in (the `inferenceVertexWorkforce*` keys), or a credential helper (`inferenceCredentialHelper`).